**`notifications/events/event` (MCP Events extension)**

`notifications/events/event` delivers one event occurrence on a push stream opened with `events/stream` in the Model Context Protocol Events extension (SEP-3415, created 2026-10-05). Its params contain `eventId`, `name`, `timestamp`, `data`, `cursor` and `_meta` with the subscription ID. Streamable HTTP carries it as an SSE `data:` frame, while stdio carries it as a newline-delimited JSON message on stdout.

```json
{"jsonrpc":"2.0","method":"notifications/events/event","params":{"eventId":"evt_001","name":"email.received","timestamp":"2026-02-19T15:30:00Z","data":{"messageId":"msg_xyz","from":"dsp@anthropic.com","subject":"MCP spec review"},"cursor":"historyId_99842","_meta":{"io.modelcontextprotocol/subscriptionId":1}}}
```